Both the `ant` CLI and the beta SDK client for Claude Models on Google Cloud (Anthropic managed) have to know your Google Cloud project and your workspace. Each can read those two values from the shell environment. Export the workspace ID as `ANTHROPIC_GOOGLE_CLOUD_WORKSPACE_ID` and the project ID as `ANTHROPIC_GOOGLE_CLOUD_PROJECT`, using your own values in place of these samples:

```bash
export ANTHROPIC_GOOGLE_CLOUD_PROJECT="my-project-id"
export ANTHROPIC_GOOGLE_CLOUD_WORKSPACE_ID="wrkspc_01AbCdEf23GhIj"
```